Mid-conversation tool changes, a beta feature of the Claude Messages API on select models, alter which tools Claude can use through `tool_addition` and `tool_removal` blocks in a `role: "system"` message. These blocks cannot directly follow a paused `assistant` turn, meaning one that ends in a server tool result. At that position the API accepts `text` blocks in a system message but not the two tool-change block types. Resume the paused turn first, then send the tool change in the next `system` message.